Hana maintains a tutoring app in C# and keeps a weekly tally of the kinds of requests that Claude declines. Her app uses beta messages, and after an SDK upgrade she has to rewrite the line that fetched the kind of refusal directly from the message.

Anthropic C# SDK 13.25.0 (2026-12-22) made `StopDetails` on beta messages return the `BetaStopDetails` union, a value that can be one of several types, of which a refusal is one. The category is read by picking the refusal out first:

```csharp
message.StopDetails?.TryPickRefusal(out var refusal) == true ? refusal.Category : null
```

The expression yields `refusal.Category` when the details are a refusal, and `null` when `StopDetails` is missing or holds another type. Libraries built against an earlier version that read this property must be rebuilt, or they throw `MissingMethodException`.